The `/fast` command in Claude Code can turn fast mode off while Claude is working. Fast mode is the faster configuration with a higher per-token cost. Once it is off, the running turn uses standard speed from its next request to the model, and so do any running subagents or in-process teammates. Before Claude Code v2.1.354, the running turn and its subagents could finish in fast mode.